Breadth and depth are the two kinds of adoption signal in Claude Enterprise analytics. Breadth describes how many members use Claude and whether usage is taking hold. Depth describes how much members rely on it. When a number on the dashboard is low, the admin's first step is to ask which of the two kinds it is, and the second step is to look where that kind of problem lives.